Scheduled deployment runs are where to look for an error when a schedule on self-hosted Claude Managed Agents stops starting sessions. The deployment's state then tells you which fix applies:

- **Paused:** its creator corrects the error and unpauses it.
- **Archived:** you create a new scheduled deployment that uses an active agent.
- **Active:** you fix the error shown in the runs. The schedule carries on in the meantime, and each run fails until the fix is in.